Webinar registration settings for a Zoom group are read with GET and changed with PATCH at `/groups/{groupId}/settings/registration`. Locked settings follow the same two methods at `/groups/{groupId}/lock_settings`, where the operation IDs are `getGroupLockSettings` and `groupLockedSettings`. The group's own settings do likewise at `/groups/{groupId}/settings`. Together these are the three group configuration paths of the Zoom Users API, as inventoried by the Zoom plugin for Claude in the anthropics/knowledge-work-plugins repository.